Claude Haiku 5.5 and Claude Opus 5.5 are compared in Anthropic's estimate for one workload: summarizing 1,000 sublease agreements that each run to 300,000 characters. The total comes to $556.00 USD on Claude Opus 5.5 and $61.75 USD on Claude Haiku 5.5. The Haiku figure is calculated at long-prompt prices, the rates for prompts over 100,000 tokens. Neither total is a fixed quote, since the length of a summary changes with the document and between runs.